**"The universal bridge between AI and enterprise action"**

This description of MCP, the connection layer that Workato uses to link Claude with business systems, came from Nasdaq's Vice President of Enterprise Solutions, Angela Stewart. A related view, that MCP is quickly becoming the standard for how AI works with corporate applications, came from the Chief Information Officer at .monks, Laurent Farci. The two executives gave these opinions in the Workato customer story published by Anthropic.